**What order should I follow when copying the tool runner's conversation?**

*I'm keeping my own copy of the messages while iterating the Anthropic Python SDK's beta tool runner with `stream=True`, so I can restart it on failure. Does the sequence matter?*

Yes. For each yielded stream, take `message = stream.get_final_message()` and append it as the assistant turn. Check its `stop_reason` next. Only for a turn that continues (`tool_use` or `pause_turn`) do you append `runner.generate_tool_call_response()`, the matching `tool_result` user turn, and only when it is not `None`.

```python
for stream in runner:
    message = stream.get_final_message()
    history.append({"role": "assistant", "content": message.content})
    if message.stop_reason not in ("tool_use", "pause_turn"):
        break
    tool_response = runner.generate_tool_call_response()
    if tool_response is not None:
        history.append(tool_response)
```

The check comes before the call because that method executes the tools.